# Field guide to the Data retention page for CMEK administrators

The Data retention page in the Claude Console is where a Google Cloud KMS key becomes a customer-managed encryption key (CMEK) for a workspace. It serves Claude Platform, and Claude Models on Google Cloud (Anthropic managed) follows the same steps, with no procedure of its own. These entries describe the controls involved.

**Dropdown menu at the top.** Select **Organization** here if the **Encryption keys** section isn't showing. Select a workspace here when you are ready to attach a key to it.

**Encryption keys (plural).** This section lists your keys and holds the **Add key** button.

**Encryption key (singular).** This setting belongs to the selected workspace. Choosing a key here starts the attachment.

**Standard data retention.** Organizations with legacy zero data retention (Legacy ZDR) select this option after choosing the workspace. Doing so makes **Encryption key** appear.

**Save.** Click it after selecting the key.

**Accept.** Legacy ZDR organizations click this on the data retention terms after **Save**.

**Checkbox and Confirm.** The checkbox states that you have read the CMEK documentation. Select it, then click **Confirm**. The attachment can't be undone: the key can't be removed from the workspace or replaced, and Anthropic can't recover the protected data if the key is deleted.

**Workspace settings updated.** This message follows the attachment. Once the key takes effect, Anthropic's calls to it show up in your cloud provider's audit log.